**CLAUDE.md compared with an output style**

CLAUDE.md is the Claude Code file that holds what Claude should know about a codebase: the project's conventions, commands, and structure. It remains loaded no matter which output style is selected. An output style serves a different purpose, setting Claude's role, tone, and response format for a session. Project knowledge therefore goes in CLAUDE.md, where switching from Concise to Explanatory, for example, doesn't remove it.